**Predict the outcome: five Claude API scenarios**

Decide what happens before reading each answer.

**1. A request to Claude Sonnet 5.6 on API version `2026-10-21` includes `temperature` 1.**
It returns a 400 error. That version accepts no `temperature`, `top_p` or `top_k` for any model. Version `2023-06-01` allows limited values, which vary by model and by whether thinking is on.

**2. `stop_sequences` contains `"Conclusion:"`, and Claude Fable 5.1 writes that string while thinking.**
The response continues. Matching happens only outside thinking.

**3. A request with server tools sets `max_tokens` to 4,000, and `usage.output_tokens` reports 6,500.**
Nothing is wrong. With server tools, a single request can call the model several times, which can push the reported count above `max_tokens`.

**4. A Ruby program and a PHP program each send `max_tokens` of 30,000 to Claude Opus 5 without streaming.**
The Ruby SDK raises `ArgumentError`, because the value is over 21,333. The PHP SDK raises nothing and lets the request run until its timeout, as C#, Java and the CLI also do for the models in the Claude models list. Python would raise `ValueError`, TypeScript `AnthropicError`, and Go and Rust an error.

**5. With Resumable Messages on, a `thinking` block is left unfinished, and the client looks for it in `content` to send it back.**
It finds nothing. The unfinished block is excluded from `content`, has no signature, and can't be returned to the API. Only the token continues it.